**What exactly goes into a "pre-warming" request for Claude's prompt cache? Do I send a dummy message?**

No new message is needed. A keep-alive, or pre-warming, request is a replay of your previous Messages API request with two edits: set `max_tokens` to 0, and remove `stream` if it was set, because a `max_tokens: 0` request can't stream. Leave the prefix identical byte for byte.

Headers count too, so send the same ones as the original call. The easy one to forget is `anthropic-beta`: if the original request had it and the replay doesn't, the beta-gated fields in the body are rejected. Sent in time, the request refreshes the 5-minute cache's lifetime.